Three custom tools power a recruiting assistant: one fetches a candidate record, one schedules an interview, and one saves a long job posting. Replies are streamed. The developer wonders whether faster argument delivery belongs only on the job-posting tool.

The Claude API's default rule is broader. When a request is streamed and defines user-defined tools (also called client tools), set `eager_input_streaming: true` on each of them, which here means all three. The flag stops the API from buffering and validating a parameter before sending it, so input streams as it is generated.

There is a condition. Without that validation, the client may receive invalid JSON. If one of the recruiting firm's front ends, such as a minimal embedded widget, has no way to handle invalid JSON, the tools in its requests should go without the flag.